Kwame's support agent occasionally needs a long guide to his company's billing database. He includes the entire guide in every session, although most tickets never touch billing.

Skills in the Claude Agent SDK are meant for reference material that the agent loads when relevant. A skill is a markdown file of specialized knowledge: the agent receives skill descriptions at startup and loads the full content on demand. Kwame saves the guide as `.claude/skills/<name>/SKILL.md`, because the SDK has no programmatic API for registering skills. He then configures `settingSources` for discovery and the `skills` option for access. In Python:

```python
from claude_agent_sdk import ClaudeAgentOptions

options = ClaudeAgentOptions(
    setting_sources=["user", "project"],
    skills="all",
    allowed_tools=["Read", "Grep", "Glob"],
)
```

The `skills` option accepts `"all"`, a list of skill names, or `[]` to disable all. If he also passes a `tools` list, it must include `"Skill"`.